**Review checklist: a draft K–2 phonics lesson from `k12-lesson-plan-creation`**

The `k12-lesson-plan-creation` skill in Claude for Teachers sets requirements for English language arts (ELA) lessons. A draft phonics/decoding lesson for K–2 can be checked against them.

**Student page**
- Is word work in big type for pointing and reading (a `display: "large"` table in the Word path), with no paragraph runs of words?
- Do word lists contain only the target pattern and graphemes already taught?
- Does the exit ticket have the child read 3–4 target-pattern words aloud, including a contrast word such as short-a among a_e? Dictation words are spoken by the teacher and never printed there.
- Is there at least one visual scaffold, a `fill_table` organizer or an annotation key? It should be registered in `shared` and pulled via `from_shared`, so the lesson plan shows the same scaffold next to its teacher-facing rationale.

**K–2 non-negotiables**
- Children do not identify words by picture, context or first-letter guessing (three-cueing).
- Phonics practice uses decodable text instead of leveled or predictable text.
- Read-alouds are instructional, using deliberately chosen complex, content-rich text.

**Sourcing**
- Does the anchor text's Materials line say where the text comes from? Public-domain text ships with the package. For copyrighted text, the line gives title, author, date and source, the teacher provides copies, and Claude mentions this in chat.
- Was any URL confirmed to resolve? If not, it is omitted and the citation stands alone.
- Were standards grounded correctly? With the Learning Commons Knowledge Graph connector connected, Claude uses the ELA section of `references/learning-commons-kg.md`. Without it, Claude works from best knowledge and the plan carries a disclaimer footer.

**Timing**
- Are the total time and each section's time realistic, without overload?